`hooks` is the Claude Code setting that runs your own commands, prompts, agents, HTTP requests, or MCP tools at points in Claude Code's lifecycle, for example before a tool call or at the start of a session. Any settings file can hold it. Hooks from user, project, local, and managed settings merge with one another. The key is unset by default, so no hooks run until you define some.